User-level actions in Zoom chat, such as posting a message once an app holds a user token, go through the Zoom Team Chat API. Getting that token means setting up OAuth for the API. Guidance on that setup appears in `oauth-setup.md`, an example under the `team-chat` skill of the partner-built Zoom plugin for Claude, which is published in the anthropics/knowledge-work-plugins repository on GitHub.